Every Sunday, a maintenance checklist at a crossword-puzzle publisher asks the same thing: can old session files start expiring again? The publisher's clue-writing agent runs on self-hosted Claude Managed Agents, and a bad upgrade sent the team back to 0.17.x.

The answer stays no until the release changes. Idle cleanup, which removes a session's `/workspace` files after a set idle time, can delete files that are still needed on 0.17.x or earlier. No number of days on that release makes it safe, so it stays off until the next upgrade. On Kubernetes, that means `dispatcher.retentionDays` stays at `0`. On Docker Compose, `.env` keeps this line:

```
CMA_SANDBOX_WORKSPACE_KEEP=0
```

Idle sessions keep their files in the meantime, so the checklist should track disk space. After the upgrade, copy wanted files before restoring the limit, because sessions past it can lose them within minutes.